Marketing copy can create a duty to substantiate without saying anything explicitly, because what a reasonable reader infers often has to be backed up as fully as what is stated expressly. How far this holds depends on the applicable advertising regime, whose treatment of such inferences should be researched. This is how Anthropic's marketing-claims-review skill, part of the product-legal plugin in the claude-for-legal GitHub repository, describes the category it calls implied claims.